**I trimmed each listed agent down to the MCP servers it needs. That settles who can reach what, right?**

Only for those listed agents. In Claude Managed Agents (beta), declaring just the necessary servers in an agent definition limits that agent, but inline agents have no definition and can't be limited that way; they use the session agent's servers and tools. To allow only agents you list, disable `inline_agents` under both `subagents` and `workflows`, and list at least one agent in each:

```json
{
  "multiagent": {
    "type": "multiagent_20261001",
    "subagents": {
      "type": "enabled",
      "inline_agents": { "type": "disabled" },
      "predefined_agents": ["agent_01J8XkN5uT3vHpLqRfWdY2"]
    },
    "workflows": {
      "type": "enabled",
      "inline_agents": { "type": "disabled" },
      "predefined_agents": ["agent_01Lm4cV8yQ2tNs7XbKdR5h"]
    }
  }
}
```

An empty list with inline agents off fails with a 400 error. Amazon Bedrock doesn't offer this type.